Money, calendar and reputation are all committed once a priced proposal reaches a customer, so Claude is told not to send one unless the business owner has explicitly said yes. It asks for that approval with one question at the end of its review, to which the owner either agrees or requests a change; a checklist of options is ruled out. Both rules appear in the output template of the proposal-builder skill in Anthropic's Small Business plugin.